**Timeline of one session in the Kubernetes tier**

This sequence follows a single `session_id` through Tier 3 of the Claude Agent SDK hosting cookbook in anthropics/claude-cookbooks, where a gateway assigns every session its own agent pod.

**Before any request.** The gateway holds warm standby pods in reserve. Their number comes from `STANDBY_POOL_SIZE` in the `agent-config` ConfigMap. Any valid tenant token can read the pool's current state:

```bash
curl http://localhost:8080/api/pool -H "Authorization: Bearer $ALICE_TOKEN"
```

**First message.** The new session claims a standby pod, or the gateway spawns one if the pool is empty. Inside the pod, `server.py` persists the transcript and its caller-ID → SDK-ID map under `CLAUDE_CONFIG_DIR=/data`. In this tier `/data` is part of the pod's ephemeral filesystem.

**Follow-up messages.** While the pod remains alive, meaning within the idle-timeout window, later messages resume the conversation just as they do in Tier 1 (local Docker) and Tier 2 (Modal).

**Reaping.** When the pod is reaped, its `/data` directory goes with it, including the transcript and the ID map.

**A late message.** The next request that carries the same `session_id` is served by a fresh pod, and that pod has no record of the earlier turns.

The cookbook accepts this behavior for a demo, remarking that "sessions outlive the curl, not the cluster." For production it says that durable storage able to survive pod recycle is needed.